**Q: If I set `max_iterations: 0` in ralph-loop, the loop quits straight away, correct?**

It does not. In the ralph-loop Claude Code plugin, `hooks/stop-hook.sh` enforces the limit only when `max_iterations` is greater than 0, so a value of 0 skips the check altogether. The values come from the frontmatter of the state file `.claude/ralph-loop.local.md`:

```bash
if [[ $MAX_ITERATIONS -gt 0 ]] && [[ $ITERATION -ge $MAX_ITERATIONS ]]; then
  echo "🛑 Ralph loop: Max iterations ($MAX_ITERATIONS) reached."
  rm "$RALPH_STATE_FILE"
  exit 0
fi
```

With a positive limit, the loop ends once `iteration` is greater than or equal to `max_iterations`. The hook then prints the stop message with the limit in it, deletes the state file and exits 0.